**Q: Writing a typed wrapper for Claude's MCP connector. Do set-wide and per-tool config need separate types?**

One type covers both. In an `mcp_toolset` (beta MCP connector, Messages API), `default_config` applies to the entire toolset and each value in `configs` applies to a single tool, but they take identical fields. There are two, both booleans: `enabled`, which says whether a tool is on (default `true`), and `defer_loading`, which withholds the tool's description from the model initially (default `false`).

```json
{
  "type": "mcp_toolset",
  "mcp_server_name": "example-mcp",
  "default_config": {"enabled": true, "defer_loading": false},
  "configs": {
    "specific_tool_name": {"enabled": true, "defer_loading": true}
  }
}
```

Make each field optional in your type, since either can be omitted.